**Claude Fable and Claude Mythos across Foundry hosting options**

Claude Fable and Claude Mythos models have adaptive thinking on Microsoft Foundry only under the option hosted on Anthropic. There, versions 5.2, 5.1, and 5 of each family support it through the Messages API. Microsoft Foundry (hosted on Azure) lists no model from either family for adaptive thinking, the feature in which Claude decides per request whether to think and for how long; its supported models come from Opus, Sonnet, and Haiku.